# Troubleshooting probes and logs on a self-hosted Claude Managed Agents server

These entries cover symptoms that involve the readiness probe, the connection limit, and the log of a self-hosted Claude Managed Agents server.

**The readiness probe answers `503`.** One cause is that the inference provider, the service that receives the server's model calls, is rejecting the server's credential. This link is on by default through `health.upstream_affects_readiness: true`. The credential check for the probe runs once per `health.check_interval`, which is `60s` unless changed and can be as short as `5s`.

**The probe answers `not_ready` after a stop signal, yet requests are still served.** This is the effect of `server.shutdown_delay`. For that long after the signal, the server continues serving while it reports `not_ready`. The delay defaults to `0s` and is capped at `5m`.

**New connections hang, or Kubernetes restarts the pod.** Look at `server.max_connections` (`CMA_SERVER__MAX_CONNECTIONS`). Once the server holds that many connections on `server.addr`, a newcomer waits until another connection closes or its own client gives up. Health probes share the limit with event streams and worker polls, and the kubelet restarts a pod whose probes wait too long. Raise the number, or return to the default of `0`, which removes the limit.

**The log doesn't show why a request failed.** Error messages from `4xx` and `5xx` responses are logged only when `logging.errors` is `true`, and it defaults to `false`. Be aware that such a message can repeat a value that the client sent. For lower-level entries, move `logging.level` from `info` to `debug`; the other levels are `warn` and `error`. If you want JSON instead of the default `text`, change `logging.format`.

```yaml
logging:
  format: json
  level: debug
  errors: true
```